# Sorting Game: Match the Request to the Mechanism in the Anthropic Java SDK

Three mechanisms in the Anthropic Java SDK reach past its typed builders when calling the Claude API. Label them as follows.

- **A:** a `putAdditional` method, for adding undocumented parameters. Security requires trusted input data only.
- **B:** a `JsonValue` (raw JSON) passed to the builder method of a documented JSON body parameter, for an undocumented or unsupported value. It excludes `model`, `maxTokens`, and a non-null `thinking` on Messages requests.
- **C:** `JsonMissing.of()`, for forcibly omitting a required body parameter. It works for only some.

Assign each card a letter, or "none."

**Card 1.** Add an undocumented body property whose value is `{ "a": [1, 2], "b": [3, 4] }`.
*Answer: A.* Lists placed inside a map produce the nested JSON:

```java
.putAdditionalBodyProperty("secretProperty",
    JsonValue.from(Map.of("a", List.of(1, 2), "b", List.of(3, 4))))
```

A plain array is simpler: `JsonValue.from(List.of("Hello", "World"))` equals `["Hello", "World"]`.

**Card 2.** Supply `thinking` on a Messages request as the raw object `JsonValue.from(Map.of("a", 1, "b", 2))`, equivalent to `{ "a": 1, "b": 2 }`.
*Answer: none.* It resembles B, but the SDK reads a non-null `thinking` before sending, and `create()` and `createStreaming()` both throw `AnthropicInvalidDataException`.

**Card 3.** See the error the Claude API gives for a non-streaming request with no `messages`.
*Answer: C.* Build with `.messages(JsonMissing.of())` and call `create()`, which gets an error from the API.

**Card 4.** Repeat card 3 with `createStreaming()`.
*Answer: none.* With `messages` omitted, `createStreaming()` throws an exception.